Whether your organization and workspace settings outlast a sign-out in Claude's `ant` CLI depends on the form of the command. A profile stores a sign-in along with those two settings. To discard the credentials of the active profile while it holds on to its organization and workspace, use the plain `ant auth logout`. To remove all profiles with nothing kept, those settings among the things cleared, use `ant auth logout --all`.

```bash
ant auth logout
ant auth logout --all
```